The console on a self-hosted Claude Managed Agents server lets you watch a session in a browser: select **Sessions**, and then pick the session. Visibility depends on how the session began. One that was started with the server API key shows up for administrators only. To follow a session from a terminal, give its ID to the `ant` CLI, replacing the example ID with yours:

```bash
ant beta:sessions connect sesn_011CZkZAtmR3yMPDzynEDxu7
```